**I've got the developer role in our Claude Platform organization. I assumed that lets me into all the workspaces, but the data team's one is off limits to me. What's missing?**

The organization developer role doesn't carry membership in the workspaces your organization creates. Organization users and organization developers get into such a workspace only when an admin adds them.

Ask an admin to open the Members page in the Claude Console (`platform.claude.com/settings/members`) and click **Add to workspace**. They make three selections: the workspace (the data team's), the organization member (you), and your workspace role, such as Workspace Developer. Clicking **Add to workspace** a second time confirms it. Tell the admin which workspace role you need, since members can have a different role in each workspace.